**Q: Two workspaces, same org, created the same week. One shows Anthropic Human Review on and the other off. Why would they differ?**

Look at how each one is set up. On Claude Platform, a new workspace that uses Anthropic-managed storage starts with Anthropic Human Review on, meaning a small Anthropic team can review what automated safety monitoring finds. A workspace that uses Enterprise Frontier Safeguards (EFS), which lets you bring your own storage and do your own review, always has it off.

So if the second workspace is on EFS, the difference is expected. It also tells you who does the reviewing there: in a workspace configured with EFS, your own team gets a Safety Case to review instead of Anthropic's team.